A school district's IT group hosts its own image registry and takes it offline for maintenance on Sunday nights. Its timetable-building agent runs overnight jobs, so the developer wants new sessions to start during that window.

On Kubernetes, self-hosted Claude Managed Agents gives each session a sandbox pod for its tools, and by default those sandboxes can't start while the registry is down. To use images that are already on the nodes, set `image.pullPolicy` to `IfNotPresent` in `cma-values.yaml`:

```yaml
image:
  registry: us-docker.pkg.dev/my-project/cma
  pullPolicy: IfNotPresent
```

This setting imposes one rule on the build process: never reuse a tag. If the group rebuilds an image and pushes it under a tag that the nodes already hold, those nodes keep running the old image. A habit of overwriting the same tag has to end before the policy is switched on.